**What license do official MCP extensions need?**

*If our Model Context Protocol extension becomes official, can we pick MIT or something of our own?*

It has to be available under Apache 2.0. SEP-2133, the MCP extensions proposal created 2025-01-21, states that official extensions MUST be available under the Apache 2.0 license. Official extensions are the ones maintained by MCP maintainers; an extension gains that status through an Extensions Track SEP, which the Core Maintainers review and have final authority over. The licensing rule is written for official extensions specifically. SEP-2133 is Final and preserved as a historical record of the accepted design, so changes made after finalization are not reflected in it.